**Q: Once a telemetry destination exists in my Claude organization, how do I inspect, edit or remove it?**

A telemetry destination is an OpenTelemetry destination registered for the organization, and the Claude API handles all three operations on one path:

```
GET    /v1/organizations/telemetry_destinations/{destination_id}
POST   /v1/organizations/telemetry_destinations/{destination_id}
DELETE /v1/organizations/telemetry_destinations/{destination_id}
```

`GET` reads the destination's configuration, its state and its most recent delivery results. `POST` is the update call, and it changes the destination's settings, its state or which workspaces it covers. `DELETE` deletes the destination and its workspace list with it. In each case, `{destination_id}` identifies the destination you are acting on.